**Q: As I understand it, the hard part of delegating at scale is getting what the founder knows out of their head and into something other people can use. Have I got Anthropic's advice right?**

You have. In its chapter on the Scale stage, Anthropic's Founder's Playbook calls this the fundamental challenge of delegating the operational layer. It has two parts. The founder first identifies the institutional knowledge that lives only in their own head or in undocumented workflows. That knowledge then gets codified into systems with three properties: they are documented, auditable and transferable. The guide adds that even founders who delegate well don't always find it obvious what to hand off and what to keep.